A lawyer who negotiates many supplier deals wants to see how her stance on liability caps has varied from one deal to the next, which means looking at several client files together. In the commercial-legal plugin (repository anthropics/claude-for-legal), two conditions must both hold. The `Cross-matter context:` flag in the practice-level CLAUDE.md, which is `off` by default, has to be `on`. And she has to ask explicitly, because the matter-workspace skill allows a skill to read across matter folders only on the user's explicit request. The skill's own example of such a request fits her case:

"compare our position on liability caps across the last five vendor matters"

Turning the flag `on` does not change everyday loading. Unless she asks for a cross-matter view, the default is still to load only the active matter.